Scrolling through a log after a silent coding session, Fatima sees that a stream ended and then reconnected. The junior operations engineer is tempted to call the problem solved.

She is reading a runner's log from a Claude Code self-hosted environment, a public beta on Team and Enterprise plans where runners inside the company network serve cloud sessions. The lines describe the streaming response that carries the session's messages through her proxy, on runners at v2.1.287 or later with the default `--log-level info`.

A single `SSE stream ended by server` line is normal. If it appears again and again, she should check the proxy's time limit for long-lived responses.

`SSE reconnected after` doesn't mean that anything reached the session. Fatima should look after it for one of the other lines, such as `SSE connect failed (`, `SSE liveness timeout`, or more `SSE stream ended by server` lines.